**`humans`, `bots`, `everyone` and `nobody` in Claude Approvals**

A people list in the Claude Approvals policy file, `.claude/approvals.yml`, names accounts and offers four group items. `humans` means every person, authors included, and every machine user, which is a user account that a script or an agent drives. It excludes the `claude` account, which Claude's cloud sessions commit as. `bots` means every bot and GitHub App, including Claude's apps and `github-actions`. `everyone` is `humans` and `bots` together, written alone with no brackets. `nobody` is written alone, and only under `findings`.

```yaml
seats: [{ count: 1, from: everyone }]
```